**Dot product or cosine similarity: when the choice makes no difference**

Cosine similarity is the dot product divided by the lengths of the two vectors, so for vectors of length 1 the two measures give the same result. A developer comparing such vectors can pick either calculation. Embeddings from Voyage AI meet this condition because they are normalized to unit length. The evaluation set in the Claude Cookbook's Retrieval Augmented Generation guide (July 2, 2024), a guide that uses Voyage embeddings for retrieval, names both methods as valid and gives that normalization as the reason for their equivalence.